**Q: My daily counts skip some dates entirely. When Claude charts them with the claude-tag-data-viz plugin, how are the holes handled?**

It depends on what the holes mean. According to the plugin's graphing skill, a timeseries with missing days misleads on a continuous axis. The skill's `chartkit` library has a helper for this, `zero_fill_days(pairs)`, which fills the missing days with zero. That is appropriate when a missing day means no events happened. The skill says to skip the helper "when zeros would be the lie", meaning the gaps come from sparse sampling and not from an absence of events. If nothing was measured on a date, plotting a zero would claim something the data does not show.